A museum's collections manager, Tomás, has an agent that helps answer staff questions. He wants it to look things up in memory without changing anything there, so he asks the developer which tools only look and which ones alter what is stored.

Claude Managed Agents on Amazon Bedrock divides its seven memory tools into two groups. Three of them read: `memory_list`, `memory_read` and `memory_search`. The other four write: `memory_write`, `memory_str_replace`, `memory_append` and `memory_delete`. Deleting counts as writing in this division.

To get what Tomás wants, the developer leaves the three reading tools on and turns off each of the four writing tools with its own `BetaManagedAgentsMemoryToolConfigParams` entry, the per-tool configuration override:

```json
{ "name": "memory_write", "enabled": false }
```

Matching entries cover `memory_str_replace`, `memory_append` and `memory_delete`.